Telling a server that an MCP client understands event subscriptions is optional (a MAY) in SEP-3415, the Final Events extension proposal of 2026-10-05 for Model Context Protocol revision `2026-07-28` onward. A client that chooses to do it uses an empty object as the settings and places the declaration in its per-request capabilities, under the key `io.modelcontextprotocol/events`:

```jsonc
"params": {"_meta": {"io.modelcontextprotocol/clientCapabilities": {"extensions": {"io.modelcontextprotocol/events": {}}}}}
```

The identifier is the same one that servers advertise through `server/discover`.